# Questions administrators ask about group mappings in Claude and Claude Console

Group mappings assign roles from Identity Provider (IdP) group membership. They combine with just-in-time (JIT) provisioning, which acts at login, or with SCIM directory sync, which acts automatically. JIT is available for Team plans, Enterprise plans and Console organizations. SCIM is not available for Team plans or for Console organizations joined to a Team plan's parent organization.

**A new hire was provisioned with the wrong role. Where do I look?**
Look in two places. In the IdP, confirm that the user sits in the correct group. In the Organization and access settings, confirm that this group is mapped to the correct role.

**We use Microsoft Entra with SCIM. Why hasn't my edit appeared?**
Entra sends SCIM changes on a 40-minute interval, so there can be a delay before Claude or Console shows them.

**I enabled mappings and lost my Admin or Owner role. Can I repair it from the IdP?**
Yes. Assign yourself to a group that maps to Admin or Owner. With JIT, logging out and back in restores access. With SCIM, either have another Admin or Owner click "Sync" in the Organization and access settings or wait for the automatic sync cycle.

**Our Primary Owner is in no mapped group. Will SCIM remove that account?**
No. SCIM sync skips the Primary Owner when the account is missing from the IdP directory or from every group mapped to a role, and it keeps both membership and role. Owners and Admins do not get this treatment.